**I kicked off a long research job in Claude on my laptop and now I'm on the train. Can I see how it's going without opening the laptop?**

Yes, open Claude Mobile on your phone. A task that you start in Claude on web or desktop also shows up in the iOS and Android apps. From there you can check its progress, answer any questions Claude has for you, and redirect the work if it has gone off course.

It also works the other way around: you can start a task from your phone, and Claude keeps working on it in the cloud. One condition matters for a closed laptop. Tasks that require files or apps on your computer need Claude Desktop to remain open.